**Q: After I switched my Claude Code job to `--output-format json`, the warnings about bad permission rules vanished from stderr. Does JSON mode drop them?**

They still get written, just to a different place. With `--output-format json` or `stream-json`, and in a background session, Claude Code sends two permission rule warnings to the debug log instead of stderr: the one about an unrecognized tool name ("matches no known tool") and the one about a path rule that "is not matched by file permission checks". Redirecting them keeps machine-read output clean.

Run with `--debug` to capture the log, then read it here:

```text
~/.claude/debug/<session-id>.txt
```

In non-interactive mode with text output, the same warnings appear on stderr.